**Four ways to check before a slash command proceeds**

Before a Claude Code slash command processes anything, its inputs and resources should be validated. Four patterns address this. One tests whether an argument has an accepted value, a second tests whether a file exists, a third confirms that the plugin's own resources are in place, and a fourth handles errors from a script that fails. They are titled argument validation, file existence checks, plugin resource validation and error handling in command-development, a skill of the plugin-dev plugin.